The first deploy of a trivia-night app after its move to Google Cloud goes badly. The old secret key is still in the deployment settings, the team's "staging" workspace is nowhere to be found, and the question-bank files uploaded last spring are missing.

This is expected when moving from an existing Anthropic organization to Claude Models on Google Cloud (Anthropic managed), because the move creates a new organization. API keys, workspaces, and Claude Console settings don't carry over. Files, skills, batches, and Claude Managed Agents resources remain in the existing organization.

The team's repair list follows from that. It grants IAM roles on the Google Cloud project, since this offering uses those for access instead of API keys. It recreates the staging workspace and redoes its Claude Console settings. It also plans for the question-bank files, which still live in the old organization.